A holding company's batch job fetches security results for all of its linked Claude Enterprise organizations in parallel. Partway through, requests start being refused as too frequent, although the team's other Compliance API jobs are quiet. The job calls the Security posture results endpoint, `GET /v1/compliance/organizations/{organization_id}/security_posture`, once per organization, because each call reads a single one.

Two limits can produce a 429 `rate_limit_error` here. One is the rate limit shared across the Compliance API, and the other is a lower limit belonging to this endpoint. A job can use up the lower one while the shared one still has room. The `error.message` text tells which limit ran out, so it is worth logging. In both cases the job should pause for the time given in `retry-after` before it sends the request again.